After a dictation prototype impresses her colleagues, a tech lead is asked whether it can ship as it stands. The prototype records the browser microphone in short pieces, sends each to Zoom AI Services Scribe and joins the returned text together.

This technique is called pseudo-streaming, and the `scribe` skill in the Zoom plugin for Claude warns that it adds four costs:

- repeated upload overhead
- chunk-boundary drift
- browser codec/container variability
- transcript stitching complexity

The skill says to treat pseudo-streaming as a fallback demo pattern and not the preferred production architecture. The workaround exists because Scribe does not expose a documented real-time streaming API surface. If the product needs actual live stream ingestion, low-latency continuous media or server-push media transport, the skill tells Claude to route the request to the plugin's `rtms` skill instead.